A developer returns a tool call's result and attaches an instruction, expecting the agent to read the script's output first and apply the instruction second. Claude Managed Agents sessions with async tools (beta) don't promise that order: the instruction can already be in effect by the time the agent gets to the output. This timing applies to a `system.message` sent with a call's result.